**`skipDangerousModePermissionPrompt` and project MCP servers**

The `skipDangerousModePermissionPrompt` setting affects the approval prompt that Claude Code normally shows in interactive sessions before using project-scoped Model Context Protocol (MCP) servers from `.mcp.json`. When the setting is present in your user settings or in managed settings, and you start the session in `bypassPermissions` mode, Claude Code skips that prompt. Both conditions are part of the rule: the permission mode at startup and the setting in one of those two places.